**What URL do I hit to change an existing Managed Agents agent on Bedrock?**

Send a `POST` request to `/anthropic/v1/agents/{agent_id}` on the host `https://bedrock.$AWS_REGION.amazonaws.com`, with your AWS region in place of `$AWS_REGION`. This is the Update Agent endpoint of Claude Managed Agents on Amazon Bedrock, which is part of the beta API. The path parameter `agent_id` is a string holding the unique identifier of the agent you want to change, for example `agent_011CZkYpogX7uDKUyvBTophP`.

The full URL looks like this:

```
https://bedrock.$AWS_REGION.amazonaws.com/anthropic/v1/agents/$AGENT_ID
```

A successful call comes back with status 200 and a `BetaManagedAgentsBedrockAgent` object, which represents a Managed Agents `agent` on Amazon Bedrock.